**"Advanced Features" samples for the Zoom Video SDK on Windows**

"Advanced Features" is one of the categories in the Zoom plugin's Video SDK Windows samples reference, and it holds five sample applications. VSDK_ServiceQuality shows network quality statistics. VSDK_TranscriptionAndTranslation demonstrates live captions. VSDK_MultiStreamVideo handles multiple video streams. VSDK_PreviewCameraAndMicrophone provides device preview before join. VSDK_ShareScreenPreprocessorDemo performs custom share processing. The Zoom plugin is a Claude plugin for planning, building and debugging Zoom integrations, located in the `anthropics/knowledge-work-plugins` repository.